**Where message content sits in a chat export**

Text, tool invocations and tool results all appear as content blocks in a response from `GET /v1/compliance/apps/chats/{claude_chat_id}/messages` in the Claude Compliance API, typed `text`, `tool_use` and `tool_result` respectively. The blocks sit in a message's `content` array, next to `created_at`, `files`, `artifacts` and a message ID like `claude_chat_msg_abcd1234`. The messages themselves are collected in `chat_messages`, which the response returns together with the chat `id`.